If a reader cannot tell what a metric means from the panel sitting above the Eval table, the id shown is too cryptic. In the full report viewer of the `/claude-api build-eval` workflow, display faults are corrected in `_state.json` or the `grade` output of the eval runner, and a fresh build follows. What an unclear metric id is missing is a `label`.